**Q: So we're showing our product's editor inside an MCP App in Claude, and the frame stays empty. The console complains about `X-Frame-Options`. Is that something Claude adds, or is it on our end?**

It's on your end. For a website embedded in an MCP App's view, a console error that names `X-Frame-Options` tells you two things about your site's response: it sends `DENY` or `SAMEORIGIN` in the `X-Frame-Options` header, and it sends no `frame-ancestors` directive.

The browser treats your editor as a third-party frame inside the view, which loads from your connector's sandbox host under `claudemcpcontent.com`. To get the editor to display, have your site send a `frame-ancestors` directive that lists that sandbox host and `https://claude.ai`.